**Questions and answers: § 101 red flags in invention-intake**

These answers describe `/ip-legal:invention-intake`, a skill in the ip-legal plugin of Anthropic's claude-for-legal repository. Its § 101 screen checks subject-matter eligibility in a first pass, and 🔴 marks a red flag.

*Does writing an algorithm as pseudocode help?*
No. The skill gives a 🔴 to a mathematical algorithm on its own, "even as dressed up in pseudocode."

*What about business and workflow inventions?*
A pure business method lacking technical implementation is a red flag. The same holds for organizing human activity (scheduling, pairing, matching, reviewing) absent a technical improvement, and for a claim that amounts to "do [known thing] on a computer" with no improvement to the computer itself.

*When does an AI/ML invention draw a red flag?*
It does so when the claim covers the function, such as recommending, classifying or predicting, and omits the specific technical means that improves how the computer carries out that function.

*Are there separate triggers for biotech and diagnostics?*
Yes, there are two. Claude flags § 101 if the claim recites a natural correlation ("if level of X is above Y, patient has Z"). It does likewise for a naturally occurring substance, such as an isolated gene or natural product, without significant human modification.

*Does a § 101 red flag rule out filing everywhere?*
It does not, because § 101 is a US standard. The skill calls the European Patent Office's "technical effect" test (Art. 52 EPC) materially more permissive for software and AI than US § 101 post-*Alice*, and it notes that JPO and CNIPA use different standards as well. An invention that screens 🔴 under *Alice* may be eligible at those offices. If the practice profile lists non-US jurisdictions, Claude warns against declining on US § 101 alone where EP/JP/CN filings are planned.